A support operations lead watches her staff jump between internal tools all day to finish a single ticket, and she asks how an AI agent could reach tools that were built in-house. Block's approach, described in Anthropic's case study, relies on MCP. Codename goose, Block's open source AI agent running internally on Claude in Databricks, uses MCP to connect diverse systems. An MCP server is the piece that links a given tool to the agent, and Block can build one for any internal tool and connect it to workflows. Block's operations team gives a working example: it uses AI through these connections to close case tickets. The same approach helps other departments at Block access the data they need.